Tidying up a container definition, a DevOps engineer notices a line that switches to an ordinary account and considers deleting it to simplify the file. The Dockerfile belongs to Anthropic's archived Long-Horizon Coding Agent Demo (riv2025-long-horizon-coding-agent-demo), built for AWS re:Invent 2025, and the line is:

```dockerfile
USER agent
```

The demo's onboarding guide says not to change it. According to the guide, `bypassPermissions` requires a non-root user, because the Claude Code CLI refuses the `--dangerously-skip-permissions` flag when running as root. The Dockerfile creates a non-root user named `agent`, with UID 1000, specifically for this reason. If she removed the line and the container ran as root, the CLI would refuse that flag. She leaves both the user creation and the `USER agent` line as they are.